L'Oréal's conversational analytics system, orchestrated by Claude, lets employees ask data questions in natural language and coordinates specialized agents to answer them. According to the Claude customer case study on the company, the system queries L'Oréal's Beauty Tech Data Platform in natural language. While doing so, it manages user identity and access controls.